**The `content_expires_at` field of a compliance review item**

`content_expires_at` is a date-time on the item returned by `GET /v1/compliance/review/items/{item_id}`, the beta Compliance API endpoint of the Claude API for flagged messages. Read the item, and save any copy you need, by that time. The value is not a guarantee of availability, because the item can stop being readable sooner.

```json
"content_expires_at": "2019-12-27T18:11:19.117Z"
```